**Scenario: the agent nobody remembered to add**

In March, a platform team prepares to use risk detection on its self-hosted Claude Managed Agents server. With the feature on, Claude reviews agents' sessions each day and reports risky acts; it can also alert the team to high-risk behavior and pause risky agents automatically. The team first confirms that its server is able to run it, because some servers can't.

Getting started takes two steps: choose the agents, then run a first check. The team has four agents and must decide how to choose.

**Path A: pick individual agents.** Priya selects the two agents that handle deployments. Her reasoning is sound as far as it goes, since the feature fits agents that work with code, credentials, or internal systems, and it can show misuse of that access without anyone reading every session history. In June, a colleague builds a billing agent with access to an internal system. Someone now has to remember the question of coverage.

**Path B: turn it on for all agents.** This is the recommended setting. The billing agent created in June is reviewed automatically, with no further action from Priya.

The team takes Path B. On the billing agent's first afternoon, its author wants results before the daily run, so he clicks **Run check** in the console on the server. One session is flagged, and the finding lays out what the agent did, the evidence, and a recommended fix.

That finding illustrates the second situation the feature suits, which is wanting to know how to fix a risk. The third is wanting to stop an agent that keeps taking risky actions, which automatic pause addresses once it is turned on.